Access to Enterprise Frontier Safeguards (EFS), the beta Zero Data Retention offering for eligible Claude customers, takes up to three steps:

1. Apply for EFS if the Programs page in the Claude Console doesn't show **Enterprise Frontier Safeguards**.
2. After Anthropic confirms eligibility, have an Organization Admin accept the terms from that Programs page.
3. Follow the EFS setup guide for the platform in use.

Two platforms take another route. The Anthropic account team provides access on Claude Models on Google Cloud (Google managed), and AWS provides it on Amazon Bedrock.